# Questions and answers: edge cases in revoking an MCP tunnel CA

These answers cover MCP tunnels in Claude Enterprise, including research preview tunnels on release 3.0.0 or later. The "in-use list" is the set of certificate authority (CA) fingerprints collected from all of the tunnel's installs before a revocation.

**How is the decision to revoke made?**
An Owner sets the in-use list beside the CAs under **Certificates** that aren't revoked. A CA absent from the list gets revoked. When all of them are listed, none does.

**All our CAs are listed, but we need room. What now?**
Remove a cluster or host whose CA isn't shared by another install. Contact your Anthropic account team when no such cluster or host exists, or when the tunnel has a single install.

**One install prints no fingerprint. Can we skip it?**
Not if it has ever connected to this tunnel. Add its old fingerprint from your records, and do likewise when the printed one can't be found under **Certificates**.

**Our CA replacement failed partway. Is the printed output enough?**
A proxy can use an old CA that the command doesn't print. After a failed or unfinished replacement, or a lost CA, add the old fingerprint if a proxy might still serve the old server certificate. If you have no record, revoke nothing and contact the account team.

**We went back to the old CA. Can the new one go?**
A proxy, including one on an added host, might still serve a certificate from it. In that case, list the new CA's fingerprint, or first complete the return on each host.

**Nobody recognizes one CA. Does revoking it settle things?**
No. Respond to a compromised tunnel as well, even if the Owner has revoked it. One entry for a CA that an install lost is accounted for, unless its key could be exposed.